**Logging in to the Claude Console**

The Claude Console presents two login options to anyone who arrives to open a Console account: "Continue with Google" and "Continue with email." They differ in what the user supplies.

The Google option relies on the credentials of an existing Google account. Clicking "Continue with Google" opens a modal, a window on top of the login page, that asks for the Google email address and password. Once the user has entered both and clicked "Next," they are authenticated into their Console account.

The email option relies on a message sent to the user's inbox. The user types an email address into the field on the login page and clicks "Continue with email." An email then arrives with the subject line "Secure link to log in to Claude Console," and it contains a login link.

Neither option involves a password that belongs to the Console itself. At this time, it is not possible to create a dedicated password for a Console account. The password typed during the Google flow is the Google account's password, and the email flow uses the emailed link. A person who looks for a way to set a Console password will therefore not find one for now.

| Option | What the user enters | What happens next |
|---|---|---|
| Continue with Google | Google email address and password | Authenticated after clicking "Next" |
| Continue with email | Email address | A login link is sent by email |